A product engineer has one folder of current notes and another of archived notes with a similar name. She wants a Terraform lookup to cover only the current folder and fears the archive will slip in.

In the Anthropic Terraform provider (public beta), the `anthropic_beta_bedrock_memory` data source reads memories, text documents at paths inside a memory store. Within its `find_one_by` attribute, `path_prefix` returns only memories whose path starts with the prefix, and omitting it lists the whole store. The prefix must end with `/` and matches whole segments, so `/notes/` matches `/notes/todo.md` but not `/notes-archive/todo.md`. The value appears in request URLs, so it should not include secrets or personally identifiable information.

```hcl
data "anthropic_beta_bedrock_memory" "current" {
  memory_store_id = "memstore_..."
  find_one_by = {
    path_prefix = "/notes/"
  }
}
```